**Patching `storedVersions` on a cluster that upgraded early**

`storedVersions` in each Agent Sandbox CRD's status is what you patch when a GKE cluster reached 1.37.2-gke.1325000 before the self-hosted Claude Managed Agents move to `v1beta1` ended and both APIs are listed:

```bash
kubectl patch crd sandboxes.agents.x-k8s.io --subresource=status \
  --type=merge -p '{"status":{"storedVersions":["v1beta1"]}}'
```

Repeat it for `sandboxclaims.extensions.agents.x-k8s.io`, `sandboxtemplates.extensions.agents.x-k8s.io`, and `sandboxwarmpools.extensions.agents.x-k8s.io`. Rerun `kubectl api-versions | grep agents.x-k8s.io` until only `v1beta1` shows, then apply the fix for that result. The patch could leave every object of a type unreadable. Consult Google Cloud support beforehand, unless step 4 of the move (storing every object as `v1beta1`) patched all objects on 1.36.3-gke.1767000 or a later 1.36 version.